A startup founder in Fukuoka reads that local firms have begun selling Anthropic's AI. She worries that she now has to go through an intermediary instead of buying the way she had planned.

She does not. Anthropic said that, alongside the reseller program for the Claude Partner Network, businesses can still buy Claude directly from Anthropic, or through Amazon Bedrock, Google Cloud and Microsoft Foundry. A reseller, meaning a partner that sells Claude and holds the commercial relationship with the customer, is an additional option next to those four routes.

Anthropic described the expansion of the network as offering more choice for both businesses and partners. For partners, reselling adds another way to serve their customers. The founder can go ahead with a direct or cloud purchase, or consider a reseller if one suits her company.